# How to read a user profile's program status on Claude Platform

Platforms that serve end customers through the Claude API use user profiles to identify each customer's traffic. After a customer links their profile to their own Anthropic organization in the Verification Portal, programs that organization is approved for apply to requests carrying the profile's ID. These steps show how to find out which ones apply.

1. **Retrieve the user profile.** Don't look for a flag that reports linking, because the profile doesn't have one. The end customer can confirm the link under **Linked accounts** in the portal.

2. **Open the `programs` field.** The C# and Go SDKs spell it `Programs`. It holds one key per program, for example `cyber` and `efs`, the latter standing for Enterprise Frontier Safeguards. In C# and Go those keys are `Cyber` and `Efs`. All keys are present on all profiles, so finding a key tells you nothing about approval.

3. **Interpret the value under the key.**

| Value | Meaning |
|---|---|
| `null` | Anthropic has no status to report for the program |
| Object, `status` is `active` | The program applies to this user profile |
| Object, `status` is `pending` or `rejected` | The program does not apply |

When Anthropic hasn't enabled programs for your organization, all of the keys come back as `null`.

4. **Handle zero data retention (ZDR) with its own check.** ZDR has separate conditions and its own status field. If an end customer applied for it, confirm that their data retention exemption is `active` before you provide ZDR to them.